**`--add-dir` order and same-named skills in Claude Code**

The order of `--add-dir` flags or `/add-dir` commands settles name clashes between two directories added from outside the project. When both contain a skill of the same name in their `.claude/skills/`, `/name` runs the skill from the directory that was added first. The skill from the later directory runs under a prefixed name of the form `/<prefix>:<skill-name>`, which the `/` menu lists and which requires Claude Code v2.1.309 or later.